CLUE Triage is the part of Anthropic's CLUE (Claude Looks Up Evidence) security platform that does first-pass triage of alerts before a human analyst sees them. Claude uses tools to enrich every alert with context from Anthropic's systems, including Slack messages, internal documentation, code repositories and data warehouses. It then assigns a disposition: false positive, true positive, malicious, or expected behavior. Each alert also gets a confidence score, so analysts know where to focus their attention.